**Which Anthropic-specific annotation documents a tool's parameters in Java? I keep looking for one in the `com.anthropic` packages.**

The annotations come from Jackson, not from Anthropic. The beta tool runner in Anthropic's Java SDK, which automates the loop of running tools for Claude, takes its descriptions from two annotations in `com.fasterxml.jackson.annotation`. Put `@JsonClassDescription` on the tool's input class to describe the tool as a whole. Put `@JsonPropertyDescription` on each public field to describe that parameter.

```java
import com.fasterxml.jackson.annotation.JsonClassDescription;
import com.fasterxml.jackson.annotation.JsonPropertyDescription;

@JsonClassDescription("Add two numbers together")
static class CalculateSum {
    @JsonPropertyDescription("First number")
    public double a;

    @JsonPropertyDescription("Second number")
    public double b;
}
```

Pass that class to `BetaRunnableTool.of`, and the class-level text becomes the tool's `description`, while "First number" and "Second number" become the descriptions of `a` and `b` in the generated JSON schema.